**Can I make a Claude chat viewable by my whole company without typing in every address? We're on Enterprise.**

Yes, on Team and Enterprise plans. In the chat's share dialog, choose "Anyone at [your organization]" under General access, and any signed-in member who has the link can view it.

The option depends on an admin setting named Share chats with everyone in your organization, which is on by default. If an admin switches it off, members can share only with specific people and groups. Chats that were already shared organization-wide are affected as well: they open only for the people and groups they were shared with, until the setting is turned back on.